Engineering and Code are the two categories under which the Claude marketplace files a plugin for working with, debugging and building Slint GUI applications. Anthropic has verified the identity of this plugin's developer, which is what the marketplace's Verified developer tier indicates. The listing with that tier and those two categories belongs to Slint AI Plugins.